OpenTelemetry tracing on Claude Platform comes in three setups: SDK tracing from the Anthropic SDK, API tracing from the Claude API, or both at once. With both in place, the SDK spans and the API spans of a request appear in one trace. A span is one step of a request, and a trace is the full record. The combined setup captures everything that either kind captures separately.